**Two upload request formats that Claude accepts**

Claude takes either of two shapes when a remote MCP server asks it to send a user's file. The newer one has `resultType` `input_required` and places the targets inside `_meta`. The older one predates the extension's adoption of `input_required`: it put `uploads` at the top level of the result and used the `resultType` `upload_required`. Both belong to the experimental `io.modelcontextprotocol/files` extension, which developers should expect to change in breaking ways.